An online-shop copywriting service archived several old resources in its Claude organization in one sweep. Its developer has since created a replacement service account, yet the Claude Console won't let him select it for the OAuth app.

The service relies on Linked billing, the Claude API beta in which customers pay for Claude usage through their own Claude organization. The sweep removed two things that the app depends on: the operator service account, which bills linked customers, and the default workspace, where requests with customers' own access tokens run.

With only the operator account archived, a new one can be chosen in the Console. When the default workspace is archived too, the Console can't select a new service account. The developer needs to contact Anthropic support at https://support.claude.com/en/articles/9015913-how-to-get-support. Meanwhile, nothing can bill as the app.